**Q: As I understand it, `setMcpServers()` in the TypeScript Agent SDK wipes every MCP server in the session and installs my new list. Correct?**

Its scope is narrower than that. `setMcpServers(servers)`, a method on the `Query` object, replaces the MCP servers that the method itself manages. Two groups fall under it: servers that were added through `setMcpServers()`, and in-process SDK servers.

The argument is a record that maps server names to `McpServerConfig` values. The promise resolves with an `McpSetServersResult`, which names the servers that were added, the servers that were removed and any errors.

```typescript
// servers is a Record<string, McpServerConfig>
const result = await q.setMcpServers(servers);
console.log(result);
```

Read the result to confirm what changed.